**Tool calls in my Claude Managed Agents session sometimes stop and wait. Can I just hardcode "allow" so they keep moving?**

Don't. The pauses come from the `auto` permission policy, `permission_policy: {type: "auto"}`, under which a tool call can stop for your approval. Your event-stream loop is what answers it, and a blanket `allow` for every paused call is never the right answer. Ask a person or apply your own rule, and reply `deny` whenever nobody is watching the run.

In the Ruby SDK, a paused tool-use event has `evaluated_permission == :ask`:

```ruby
client.beta.sessions.events.send_(
  session.id,
  events: [{
    type: "user.tool_confirmation",
    tool_use_id: event.id,
    result: approve(event) ? "allow" : "deny"
  }]
)
```

`approve` is a method that you write yourself. Make it return false for unattended runs.